**My 1400x1400 image is under Claude Haiku 4.5's 1,568 px edge limit. It should pass through untouched, correct?**

No. Every Claude model's maximum native resolution has two parts: a long-edge limit and a limit on visual tokens (28×28-pixel patches). Exceeding either one triggers downscaling. Claude Haiku 4.5 is on the standard tier, which allows 1,568 visual tokens, and your square needs 50 × 50 = 2,500. The image is therefore scaled to the largest size that fits the tier, with its aspect ratio preserved, and this puts a ceiling on its token cost.

One category is treated differently: screenshots and zoom images returned to the computer use and browser use toolsets are rejected with a validation error when oversized, so your application has to resize those first.